Sofia, a podcast producer on Windows, tried the near-daily versions of Claude's app, hit a glitch, and switched back to the default. The version number didn't change, and she is now thinking about uninstalling and starting fresh.

What she sees is how release channels work in Claude Desktop. Going from Latest back to Stable doesn't replace the installed version, because the app only moves to newer versions. Sofia keeps her Latest version until a newer Stable version comes out. Until then, she doesn't receive Stable updates, including urgent fixes, which can contain security fixes. If a Latest update has already downloaded, it still installs when she restarts.

She shouldn't reinstall Claude Desktop to get back sooner. Reinstalling can put data stored on the computer at risk, especially on Windows. Leaving "Stable" selected in Settings > Desktop app and waiting for the next newer Stable version completes the switch.